**Feature spec: a status board for message batches**

*Goal.* Build an internal page that shows the team's message batches on Claude Models on Google Cloud (Anthropic managed). The backend runs under the predefined Google Cloud IAM role Claude Viewer (`roles/claude.viewer`).

*Rule for scoping features.* Permissions are named `resource.verb` and are checked on a workspace or on the Anthropic organization. The read-only ones end in `get` or `list`, and Viewer holds all of those for workspace resources. A feature fits this role if its permission has one of those two verbs and applies to a workspace resource.

*In scope.*

- **Batch table.** `GET /v1/messages/batches` uses `messageBatches.list`.
- **Batch detail.** `GET /v1/messages/batches/{message_batch_id}` uses `messageBatches.get`.
- **Model reference panel.** `GET /v1/models` uses `models.list`, and `GET /v1/models/{model_id}` uses `models.get`. All three predefined roles include both.

*Out of scope under Viewer.*

- **Cancel button.** `POST /v1/messages/batches/{message_batch_id}/cancel` uses `messageBatches.cancel`.
- **Delete button.** `DELETE /v1/messages/batches/{message_batch_id}` uses `messageBatches.delete`.
- **Submit form.** `POST /v1/messages/batches` uses `messageBatches.create`.

Of the predefined roles, only Claude User (`roles/claude.user`) and Claude Admin (`roles/claude.admin`) carry these three. Adding any of the buttons later means the backend needs more than Viewer.

*Known consequence.* The board displays metadata only, yet its credentials reach further. `messageBatches.get` authorizes `GET /v1/messages/batches/{message_batch_id}/results` as well, so the backend is able to download batch results. The same role can fetch file content through `files.get` and skill version content through `skills.get`, even though the board calls neither route.